Consider an application whose Claude API calls all come from pods on EKS. Its developers have a shorter setup available than the AWS STS `GetWebIdentityToken` route, because one Workload Identity Federation (WIF) option involves fewer configuration steps. That option stops at the pod boundary, so it would not carry over if some of the code later moved to Lambda. The pod-only option is the Kubernetes projected-token path.